**Self-check: predict the fallback credit error**

Each scenario below involves fallback credit on the Claude API, the beta feature with which a refused request is retried on another model, with a token from the refusal, so that caching the conversation isn't paid for twice. Every retry fails with a 400 `invalid_request_error`. Name the message and the fix before reading the answer.

**A.** A job redeems a token that came from a message thread. A duplicate of the job then sends the same token.

*Answer:* `fallback_credit_token: has already been redeemed; retry without it`. Tokens from a message thread are single-use, so the duplicate has to go out with no token.

**B.** A script sends the retry from a sandbox whose networking is limited.

*Answer:* `fallback_credit_token: cannot be redeemed from a sandbox with restricted network access; retry without it`. Code in that environment can't redeem the token. Omit it and retry.

**C.** A developer changes `fallback_credit_token` from a string to an object, and the request has no `fallback-credit-2026-07-01` beta.

*Answer:* `fallback_credit_token: Input should be a valid string`. Sending the beta fixes it, and so does going back to the string form.

**D.** The refusal arrived in the workspace used for a chat app, and a worker in the analytics workspace sends the retry.

*Answer:* `fallback_credit_token: does not belong to this workspace`. The retry has to originate in the chat app's workspace, where the refusal was received.

A and B end with the token removed. In C and D a corrected retry can keep it, as long as no more than 5 minutes have passed.